Thousands of podcast transcripts were queued for summarizing in a single batch on the Claude API, and none of them ran. One request had been copied from the live chat code, along with a setting that retries refusals on a backup model.

That setting is `fallbacks`, the request field of server-side fallback, a beta feature in which the API retries a refused request on another model. Batch requests don't support it. The API answers with a 400 `invalid_request_error`:

```text
requests[{index}] (custom_id='{custom_id}'): The `fallbacks` parameter is not supported for batch requests.
```

The rejection covers the whole batch, so one request that sets `fallbacks` is enough to stop all the others. The `{index}` and `{custom_id}` values in the message point to an offending request. Check the rest of the batch for the field too, then resubmit without it.